**Q: We're on Claude Fable 5 and already use `tool_addition` blocks happily. Can I plan on the in-conversation effort switch too?**

Not on that model. The Claude API's cache-preserving mid-conversation forms are gated separately, and the effort one covers fewer models. Claude Fable 5, Claude Mythos 5 and Claude Opus 4.8 support system messages inside `messages` and the beta `tool_addition` / `tool_removal` blocks. None of the three is listed for the effort message, `{"role": "system", "content": [], "output_config": {"effort": ...}}`, which sits behind the `mid-conversation-output-config-2026-07-01` beta header. That message is available on Claude Fable 5.1 and 5.2, Mythos 5.1 and 5.2, Opus 5, 5.5 and 5.6, Sonnet 5.5 and 5.6, and Haiku 5.5 (thinking on only). On Claude Fable 5, pin effort per route.